A playbook for scaling agents comes out of lessons specific to each company: how its own data connects to agents, which prompting suits its use cases, and which workflows have to change. Startups gather those lessons from their earliest deployments, on top of the quick wins those projects bring. Anthropic makes this point near the close of its article "Building AI agents for startups".